# Before and after: moving part of a CEL condition into a static matcher

A federation rule in Workload Identity Federation (WIF) uses its `match` block to decide whether Anthropic accepts a JWT in exchange for a short-lived access token. This rule began with a `condition` alone, written in Common Expression Language (CEL).

**Before**

```text
claims.sub.startsWith("repo:acme-corp/") && claims.ref in ["refs/heads/main", "refs/heads/release"]
```

The expression reads `claims`, the only variable available, which holds the whole decoded claim set as a map with nested objects as nested maps. It must evaluate to `true` for the token to pass.

CEL conditions are security boundaries: an expression that is `true` for unintended inputs hands out unintended access. Static matchers are preferred wherever they can state the constraint, and the subject test is such a case.

**After**

```json
{
  "match": {
    "subject_prefix": "repo:acme-corp/*",
    "condition": "claims.ref in [\"refs/heads/main\", \"refs/heads/release\"]"
  }
}
```

**What to check in the rewrite**

- The trailing `*` matters. With it, `sub` must start with `repo:acme-corp/`. Without it, `subject_prefix` demands that `sub` equal the value exactly. Case counts either way, so `repo:Acme-Corp/api` fails.
- The `&&` between the two tests is preserved, because a JWT must satisfy every populated matcher among `subject_prefix`, `audience`, `claims` and `condition`.
- The branch test stays in CEL because it allows two values, while each `claims` entry requires one exact string. CEL is also the tool for nested, numeric, boolean, list and map claims.
- Simplification has a floor. At least one of `subject_prefix`, `claims` or `condition` must remain, since Anthropic rejects a block that is empty or has only `audience`, to guard against rules that accept all of an issuer's tokens.